The generator-verifier pattern pairs an agent that produces output with an agent that evaluates it. Anthropic recommends it when output quality is critical and the evaluation criteria can be made explicit. It lists these as effective uses: code generation, where one agent writes code and another writes and runs tests; fact-checking; rubric-based grading; compliance verification; and any domain where an incorrect output costs more than an additional generation cycle.